A documentation page that describes a feature without naming Claude Models on Google Cloud (Anthropic managed) does not settle an open question about support there. The same goes for a feature with no page at all. In both cases, a feature flagged as unverified for this platform keeps that flag and needs a test before anything depends on it. Thinking block-binding controls (`thinking.block_binding` with `input_transformations`) fall in this group, which is labeled "unconfirmed".